Viktor works on a library that other developers use to connect apps to servers. His first idea for discouraging outdated features is blunt: throw an error whenever the other side announces one of them.

For the Model Context Protocol (MCP), SEP-2577 (created 2026-04-14, Final) does not allow that. It deprecates Roots, Sampling and Logging, yet during the deprecation period implementations that encounter the deprecated capabilities MUST still handle them correctly. The recommended signal is softer: implementations SHOULD emit a warning, for example in logs or developer tooling, when deprecated capabilities are negotiated.

Viktor replaces the error with a warning in his library's log output whenever a capability such as `ClientCapabilities.sampling` or `ServerCapabilities.logging` is negotiated, and lets the session carry on normally. Since the SEP is a historical record, he verifies against the current MCP specification.